**Why the wrong tunnel is pruned selectively after an MCP tunnel correction**

When an install of a Claude Enterprise MCP tunnel has used another tunnel's ID or tokens, correcting the value can leave credentials behind on that other tunnel, called the wrong tunnel. The cleanup treats the two tunnels differently. (For a research preview tunnel, it applies only on release 3.0.0 or later.)

The certificate authority (CA) is revoked only on the wrong tunnel. Revocation takes effect at once: every install that still uses the CA has its requests fail immediately. The failure lasts until one of two things happens, which are that an Owner adds the CA again or that the CA is replaced.

The wrong tunnel is wrong only from the corrected install's point of view. It can have installs of its own, and each token or CA that one of them still uses has to be kept.

Tokens to revoke there come from two places. The corrected install's own tokens are the first. The second is the tokens that its added hosts used on that tunnel. Suppose a Docker Compose deployment has a first host and two added hosts, and all three used tokens from the wrong tunnel. All of those tokens are revoked, apart from any that an install of the wrong tunnel still uses.

An operator can prepare the list, but the revocations are made by an Owner, meaning an Owner or Primary Owner. That person opens the wrong tunnel's page from **Organization settings > Tunnels** in claude.ai and revokes the listed credentials there.